Listing who is on a named opportunity in Common Room requires stating the junction explicitly: a Contact query that leaves out the Opportunity Contact Role object comes back empty. Claude therefore wraps the Opportunity group inside the Contact Role group and matches the name with `stringFilter` on `objectName` using `eq`. Passing many names through `stringListFilter` raises an error on that field, so they are combined in an `or` group instead. No action logs are needed for this `list_objects` lookup, which opens path B, the spot check of up to 10 opportunities in the Common Room plugin's roi-attribution skill.